**How to Begin a Genomics Analysis with the Bio Research Plugin for Claude**

Bio Research, a Claude marketplace plugin for life science researchers, includes deep analysis workflows for single-cell data and for sequencing data. The steps below show how to find those workflows and match one to a dataset.

**Step 1: Get oriented.** With the plugin added to Claude, enter this command:

```
/start
```

It displays the tools that are available and helps a user get oriented in the plugin.

**Step 2: For single-cell RNA-seq data, use the single-cell workflows.** RNA-seq is short for RNA sequencing. Bio Research can run automated quality control on single-cell RNA-seq data. It can also use scvi-tools for two tasks, batch correction and cell type annotation.

**Step 3: For a sequencing pipeline, launch nf-core.** The plugin can start nf-core bioinformatics pipelines for three kinds of analysis:

- RNA-seq
- variant calling
- ATAC-seq

**Step 4: Decide where the input comes from.** The nf-core pipelines that Bio Research launches are not limited to a researcher's own files. They work on local data, and they also work on public data from GEO/SRA.

A researcher with a single-cell RNA-seq dataset that needs cell types assigned would follow Step 2 and use scvi-tools. Someone who wants to run variant calling on a public GEO/SRA dataset would follow Steps 3 and 4 instead.